A technical writer is drafting a system prompt for a note-keeping agent. Listing the agent's notes folder, he spots a dotfile he did not create and asks whether the prompt should tell the agent what to do with it, and whether it will turn up among the saved notes.

The file is `.anthropic-memory-store`, and it appears in each memory store mount in the docker-memory demo of the anthropics/claude-quickstarts repository. A mount is the local directory, for example `/mnt/memory/user-preferences`, into which the Python SDK downloads the memory files held on the server. The marker is how the SDK decides to trust that folder. It never syncs, so it is not uploaded with the agent's memory files. Agents can ignore it, which means his prompt in `agents/memory-demo.md` needs no instruction about it.